**Briefing: Get Chat Project Usage in the Claude API**

Get Chat Project Usage is an endpoint in the Claude API that returns per-project activity for a given day. Anthropic documents it on the reference page titled "Projects", at https://platform.claude.com/docs/en/api/organization/analytics/apps/chat/projects.

The endpoint is called with the HTTP method GET, the method used to read data, at this path:

```
GET /v1/organizations/analytics/apps/chat/projects
```

After the `/v1` prefix, the path runs through `organizations`, `analytics`, `apps` and `chat` before ending in `projects`. The path uses the plural `organizations`, while the address of the documentation page uses the singular `organization`.

Anthropic describes the operation in one sentence: "Get per-project activity for a given day, with cursor-based pagination." That sentence sets three properties.

- **Breakdown:** Activity is reported project by project.
- **Time span:** The activity returned belongs to a given day.
- **Delivery:** The endpoint uses cursor-based pagination. Pagination means that a long result set is split into pages, and a cursor is a marker of position in that set from which the next page continues.